A Flask route receiving Claude Managed Agents webhooks has two outcomes: status 400 with the text `invalid signature` when verification raises an exception, or an empty 204 once the event has been handled. Which one applies is decided by wrapping a single Python SDK call in `try`/`except`, giving it the raw body and a dict of the request headers. That call is the beta method `client.beta.webhooks.unwrap()`, on an `anthropic.Anthropic()` client. The route's body looks like this:

```python
try:
    event = client.beta.webhooks.unwrap(
        request.get_data(as_text=True),
        headers=dict(request.headers),
    )
except Exception:
    return "invalid signature", 400

# process event
return "", 204
```